**Q: Zoom Contact Center call, SMS and email history: which endpoints?**

Use the Logs tag of the Zoom Contact Center API. It has five operations, and all five are GET requests under the base URL `https://api.zoom.us/v2`.

| Endpoint | What it lists | Operation ID |
|---|---|---|
| `/contact_center/email/messages` | Email message history | `getEmailMessageHistory` |
| `/contact_center/messaging/messages` | Message history | `getMessageHistory` |
| `/contact_center/sms` | SMS logs | `listSMS` |
| `/contact_center/voice_calls` | Voice call logs | `listVoiceCall` |
| `/contact_center/work_item/messages` | Work item message history | `getWorkItemMessageHistory` |

For the three kinds of record in your question, calls come from `/contact_center/voice_calls`, SMS from `/contact_center/sms` and email from `/contact_center/email/messages`.